Promotion to a dedicated tool means taking an action that a Claude API agent would otherwise run through bash and giving it a tool of its own. The harness, which is the developer's code for handling tool calls, then has a hook specific to that action, with typed arguments in place of an opaque command string. It can intercept the call, gate it, render it or audit it.